A conversation on the Claude Messages API normally stops at a tool call, because the call has a single result and nothing proceeds until it comes. Letting one call receive several results changes that: the application can answer early, the exchange carries on while the tool works, and the outcome follows afterward. A call handled this way is an async call, part of the async tools feature that select models, including Claude Opus 4.8, support.